Once her campaign is scheduled, a candle maker asks what she ought to do next. Earlier in the session she said she wasn't interested in help with ads.

The canva-creator skill in Anthropic's small-business plugin ends with a closing offer. Claude gives one line on what the campaign now contains, then names the single most relevant next step with its trigger phrase. Usually that is "is my marketing working?", the phrase for the `growth-pulse` skill, once posts start going out. Up to two others may follow: "make the content" (`social-content-engine`) for the standing calendar, or "my ads" (`ad-manager`). Three offers is the maximum. The skill never re-offers something the owner declined in that session, so `ad-manager` stays off her list.